**My file has several Claude tools now and I keep losing track of which schema belongs to which function. Any naming convention people follow?**

Use a consistent pattern like `function_name_schema`: take the function's name and add `_schema`. The schema for a `get_current_datetime` function becomes `get_current_datetime_schema`, which makes the pairing visible at a glance. In Python:

```python
get_current_datetime_schema = {
    "name": "get_current_datetime",
    "description": "Returns the current date and time formatted according to the specified format",
    "input_schema": {...}
}
```

The variable holds the tool specification that Claude reads, while the `name` field inside it carries the function name itself. Applying the same pattern to every tool keeps the code organized, including when you paste in schemas that Claude generated for you.